**Q:** I thought that once a session showed up in `/resume` and opened, Claude Desktop was done validating it. But on my SSH host it refused at my first message, saying something about a command that would run by itself. What happened?

**A:** Opening the session isn't the last check. When you send the first message in a resumed SSH remote session, Claude Desktop examines the session's files once more, and it rejects a file that records a deferred tool call. The details for that refusal read:

```text
Claude Code wasn't started, because this session's file on the host couldn't be checked, can be changed by another user, or holds a command that would run by itself.
```

That text lists three possible causes, and a command that would run by itself is one of them.